**Q: I'm writing an event handler for Messages API streaming. What sequence of events makes up one tool call?**

A tool call is a content block of type `tool_use`, and it streams in three stages. One `content_block_start` event opens the block, one or more `content_block_delta` events fill it, and one `content_block_stop` event closes it. Each of these events carries the block's `index`. A call whose input arrives in three pieces produces five events:

```json
{"type": "content_block_start", "index": 0,
 "content_block": {"type": "tool_use", "id": "toolu_01",
                   "name": "lookup_project_status", "input": {}}}
{"type": "content_block_delta", "index": 0,
 "delta": {"type": "input_json_delta", "partial_json": "{\"project_"}}
{"type": "content_block_delta", "index": 0,
 "delta": {"type": "input_json_delta", "partial_json": "id\": \"MEG-2"}}
{"type": "content_block_delta", "index": 0,
 "delta": {"type": "input_json_delta", "partial_json": "026-0142\"}"}}
{"type": "content_block_stop", "index": 0}
```